`DefaultAioHttpClient` switches the async client of the Anthropic Python SDK from its default HTTP backend, `httpx2`, to `aiohttp`, which improves async performance and concurrency. Install the extra with `pip install "anthropic[aiohttp]"`, then pass an instance as the `http_client` argument of `AsyncAnthropic`.

```python
import asyncio
from anthropic import AsyncAnthropic, DefaultAioHttpClient


async def main() -> None:
    async with AsyncAnthropic(http_client=DefaultAioHttpClient()) as client:
        message = await client.messages.create(
            max_tokens=1024,
            messages=[{"role": "user", "content": "Hello, Claude"}],
            model="claude-opus-5-6",
        )
        print(message.content)


asyncio.run(main())
```